A founder whose problem resembles one of Anthropic's official Claude Managed Agents cookbooks should get a build kit that reuses that cookbook's tools, resources and event flow instead of a newly invented config, plus a link to the cookbook in NEXT-DIRECTIONS.md for further reading. Earlier, at the opening of the interview, the same founder should be shown the 2–3 agent archetypes nearest to their idea as concrete examples. Both instructions to Claude come from `examples-bank.md`, the example bank of the launch-your-agent skill in the GitHub repository anthropics/launch-your-agent.